**Question:** I figured AI chatbots were only good for short stuff like replying to emails. Could Claude help with something as big as a screenplay?

**Answer:** Yes, Claude isn't limited to short messages. Anthropic's Claude can help you write across different formats and styles, and the range runs from very small pieces to very large ones. At the short end, it can help draft a text message or an email. At the long end, it can help with a screenplay or a novel. So your screenplay falls within what Claude helps draft, and so does the quick reply you need to send to a colleague.